**Signature of `vaults.archive` (Claude Managed Agents, Ruby SDK)**

`client.beta.vaults.archive(vault.id)` is the Ruby SDK call that archives a vault in Claude Managed Agents, which is reached through the beta namespace. A vault is the object that holds credentials for MCP servers. The vault's ID, a string such as `"vlt_01ABC..."` returned when the vault was created, is passed positionally and needs no keyword in front of it.

```ruby
client = Anthropic::Client.new
client.beta.vaults.archive(vault.id)
```